The thinking toggle, offered on some Claude models, switches Claude's enhanced reasoning on or off. Turning it off when that reasoning isn't needed helps conserve the context window (the information Claude can work with in one chat) and usage limits. Thinking is always on for certain models, such as Claude Opus 5.5 and Sonnet 5.5. On those, users should choose a lower effort level instead.